**Q: We're building a little internal dashboard in Go, and I'd love to show the connector requests in our organization, then let someone click into one. What does Anthropic's SDK give me for that?**

The beta resource `client.Beta.Organization.ConnectorRequests` in anthropic-sdk-go has a read method for each view. For the overview, `List` calls GET /v1/organizations/connector_requests and returns `*pagination.PageCursor[anthropic.BetaConnectorRequest]`. For the detail view, `Get` calls GET /v1/organizations/connector_requests/{directory_connector_id} and returns `*anthropic.BetaConnectorRequest`.

```go
var listParams anthropic.BetaOrganizationConnectorRequestListParams
page, err := client.Beta.Organization.ConnectorRequests.List(ctx, listParams)

var getParams anthropic.BetaOrganizationConnectorRequestGetParams
request, err := client.Beta.Organization.ConnectorRequests.Get(ctx, directoryConnectorID, getParams)
```

`Get` identifies the request by `directoryConnectorID`, a string that fills the `directory_connector_id` path parameter. Both methods take a `context.Context` first and return an `error` as their second value.